Local session transcripts, which record sessions running on users' machines, have a default retention of 6 years in the Compliance API for Claude Enterprise. If the organization has set a finite custom conversation retention period, that period applies instead of the default. In organizations with HIPAA readiness enabled, the retention period is 30 days.